**Can developers sign in to our cloud provider from inside Claude Code?**

Yes. When you manage Claude Code from the Enterprise Admin Console, it can sign developers in with in-app Google, Workforce Identity, or Entra ID sign-in. Support depends on the Claude Code version.

On a version that has your in-app sign-in, Claude Code refuses each prompt until the developer signs in with `/login`. Developers who use VS Code run this in a terminal instead:

```
claude auth login --organization-gateway
```

The `broker` flow is an exception, because Claude Code in the terminal can't use the OS identity broker. For Workforce Identity or Entra ID on that flow, allow browser sign-in, and Claude Code 2.1.345 and later signs developers in with the browser.